Two Go services can call the Claude API on the same day and still run under different API versions. This happens when they depend on different major versions of the Anthropic Go SDK, released while different API versions were current. Each service gets the API version that was current when its own SDK major version came out, so the SDK's major version is what to check.